**Questions and answers on the STOP classification in use-case-triage**

The use-case-triage skill, in the privacy-legal plugin of Anthropic's claude-for-legal GitHub repository, sorts a data processing activity into one of four classifications. STOP is the one tied to privacy policy conflicts.

*What leads to STOP?*
A direct conflict between the proposed activity and a commitment in the company's privacy policy.

*Can Claude soften the result to a warning?*
No. The instruction reads: Not "proceed with caution." The conflict must be resolved first, by updating the policy or by redesigning the activity, and only then does the activity proceed.

*How is a data flow to a vendor handled?*
Suppose the policy says "we don't sell or share data with third parties" and the activity passes data to a vendor for the vendor's own purposes. The skill lists this as a common conflict and directs Claude to research whether the flow falls within a regulated "sale," "share," or other disclosure category, taking each applicable regime into account.

*What does a STOP result contain?*
It names the specific privacy policy commitment or principle in conflict. Under the heading "To proceed, one of these has to change," it then sets out two options:

- **Option A:** redesign the activity so that it doesn't create the conflict.
- **Option B:** update the privacy policy to cover the processing.

*Is a policy update enough by itself?*
Option B requires a review of whether the update is itself consistent with lawful basis.

*What if neither option works?*
Claude is instructed, "Don't offer a path forward if there isn't one." When the processing simply can't be reconciled with stated commitments or lawful basis, the output is to say so.